**Choosing when Claude answers in a Slack channel**

The timing of Claude's replies in a Slack channel has four options, each sent as an object whose `type` is `automatic`, `mention_only`, `always_awake`, or `thread`. A channel or organization might not have all of them. If you set one and later want to undo it, `null` won't work here, and the substitute is the `automatic` option shown below. The setting in question is `reply_mode`, part of the Claude Tag API, a beta on the Claude Enterprise plan.

```json
{"settings": {"reply_mode": {"type": "automatic"}}}
```